Two teams share a template for granting Claude access to Azure services. It works for the first, but the second team's parking-permit chatbot is always denied, although its client ID was pasted correctly under `azp`. The chatbot's decoded token shows `ver` as `1.0`.

Under Workload Identity Federation, a federation rule lists claims that a Microsoft Entra token must carry before it can be exchanged for an Anthropic access token. If the rule names a claim that the token lacks, it never passes. A v1.0 token puts the calling identity's client ID in `appid`, not `azp`, and no token contains both claims. Change the claim name for v1.0:

```json
"match": {
  "audience": "api://<APP_ID>",
  "claims": {
    "appid": "<CALLER_CLIENT_ID>",
    "tid": "<TENANT_ID>"
  }
}
```

Set `audience` to the decoded `aud` value. Matching on `oid`, the managed identity's object ID, works with both token versions.